Capital providers, technical assistance providers, policy makers and other funders make up the ecosystem that shows up for small business owners, and one community development financial institution means to shape it with research-driven insights. The starting point is a feedback loop for owners, on the condition that both they and their workers consent. "We want that amplifier effect," said Bulbul Gupta in June 2026, describing this aim as CEO and President of Pacific Community Ventures.